**A broken build or a failing pod: what to hand Claude Code**

When a Kubernetes pod is failing and the evidence is on a dashboard, capture a screenshot and get it into Claude Code by pasting it, dragging it, or @-mentioning the file. Then ask why the pod is failing and request the exact commands that fix it. When a build breaks, the error output goes into the prompt first, followed by `here is a build error. fix the root cause and verify the build succeeds`. Both approaches come from the Claude Code prompt library's debugging examples.